**Timeline of a grow-pipeline run**

This is the order in which Claude works through the grow-pipeline skill from Anthropic's small-business plugin.

1. **Market read.** Claude scans public sources on the owner's competitors and market. The skill prohibits skipping this step to get to the list sooner, since it is what keeps each prospect's reason specific and not generic.
2. **List.** The `lead-finder` skill builds ranked prospects, and the owner approves them. This is the first decision.
3. **Copy.** The `outreach-composer` skill drafts messages, which the owner reads and edits. This is the second decision.
4. **Send.** Sending is a third decision with its own approval.
5. **CRM write.** The `crm-autopilot` skill logs the touches, and writing to the CRM is the fourth decision. Claude must not stretch one approval to cover all four.
6. **At any point.** Should Apollo, HubSpot or the mail connector fail, Claude names it and asks whether to retry, fall back to files, or stop.
7. **Recap.** One paragraph states what the market read said, how many prospects made the list and how it was built, how many messages were drafted versus sent and to whom, what was written to the CRM, and what still needs the owner.
8. **Close.** Claude notes that the funnel is filled and every touch is logged, then offers next steps. The natural one is `speed-to-lead`, which catches the replies and new inbound from this outreach before they cool. Nearby are `/reactivate`, for winning back customers already lost, and `growth-pulse`, for seeing whether the pipeline push shows up in the numbers. Claude makes at most three offers and skips any the owner already declined in that session.